**Q: I've always thrown away MCP pagination cursors on reconnect because of the "don't persist cursors across sessions" advice. Is that still the guidance, and if not, are saved cursors guaranteed to keep working?**

The advice is gone, but no guarantee replaces it. SEP-2567 (created 2026-03-11) removes sessions from the Model Context Protocol, and the recommendation that clients not "persist cursors across sessions" disappears with them. The proposal leaves cursor stability and snapshot consistency outside its scope, so it does not promise that a saved cursor stays valid or that later pages reflect the same snapshot of the data. SEP-2567 has Final status and records the design as accepted; the current MCP specification and its changelog give the authoritative requirements.